**My plan was to assemble the `thinking` setting as a Java `Map`, wrap it with `JsonValue.from(...)`, and put it on my Messages params. If `create()` dislikes that, streaming should let it through, correct?**

Streaming won't help. In the Anthropic Java SDK, a non-null `thinking` value on a Messages request can't be supplied as a `JsonValue`, the SDK's raw JSON type. The SDK reads `thinking` before it sends the request, so `create()` and `createStreaming()` both throw an `AnthropicInvalidDataException`.

Passing a `JsonValue` to a builder method is the SDK's way to give a documented JSON body parameter an undocumented or unsupported value. A non-null `thinking` is one of three exceptions on a Messages request, and the other two are `model` and `maxTokens`.